**`terraform destroy` errors out on my Anthropic resources. Help?**

*I built a test environment and agent for Claude Managed Agents. I never turned on any protection, yet destroy refuses to run.*

You didn't have to turn it on. Deletion protection is enabled by default in the Anthropic Terraform provider (beta), and `terraform destroy` stops with an error until you switch it off.

Cleanup takes two stages. First, add this line to both the `anthropic_beta_environment` block and the `anthropic_beta_agent` block:

```hcl
deletion_protection = false
```

Apply that edit, and only then destroy:

```bash
terraform apply
terraform destroy
```

The destroy deletes the environment and archives the agent.